**`test-commands.sh`: slash command test suite**

`test-commands.sh` is a test suite script in the testing-strategies reference of the command-development skill (plugin-dev plugin). It iterates over each `.md` file in `.claude/commands`, runs `validate-command.sh` to check structure and `validate-frontmatter.sh` to check frontmatter, and increments `FAILED_TESTS` for every failed check. The script exits with `FAILED_TESTS` as its exit code.

```bash
TEST_DIR=".claude/commands"
FAILED_TESTS=0

for cmd_file in "$TEST_DIR"/*.md; do
  cmd_name=$(basename "$cmd_file" .md)
  echo "Testing: $cmd_name"

  if ./validate-command.sh "$cmd_file"; then
    echo "  ✓ Structure valid"
  else
    echo "  ✗ Structure invalid"
    ((FAILED_TESTS++))
  fi

  if ./validate-frontmatter.sh "$cmd_file"; then
    echo "  ✓ Frontmatter valid"
  else
    echo "  ✗ Frontmatter invalid"
    ((FAILED_TESTS++))
  fi
done

exit $FAILED_TESTS
```